**A kiosk that gives up on the first refusal**

Visitors at a science museum ask questions at a touchscreen kiosk backed by the Claude API. Its HTTP client recognizes only 429, 500 and 503. When status 529 arrives one busy morning, the kiosk treats it as fatal and shows an error screen until staff restart it.

HTTP 529 is the Claude API's Overloaded error, with type `overloaded_error`. It is caused by high API demand or by service capacity being reached. The condition is temporary and retryable, so the same request can be sent again unchanged.

The fix is to retry with exponential backoff, for example waiting one second, then two, then four. The developer can add 529 to the client's retry list, or adopt an Anthropic SDK, which retries 429 and 5xx errors with backoff automatically (default `max_retries=2`).